**The `mcp-proxy` container in my Claude Platform MCP tunnel stack keeps exiting. Are there known culprits I should grep the logs for?**

Look for these two messages, each of which stops the proxy. MCP tunnels are in research preview.

`cannot unmarshal !!seq into map[string]string` tells you `routes` was written as a YAML list. The proxy expects a map from name to URL:

```yaml
routes: { name: http://host:port }
```

`open /data/tls.key: permission denied` tells you the key file has mode `0600`, which the proxy can't read because its container runs as a non-root user. Change the mode:

```bash
chmod 644 data/tls.key
```